**Q: Does the grading rubric for a deployment outcome need some structured schema? I've been assuming it has to be JSON in an uploaded file.**

It needs neither JSON nor an upload. In the Claude API's Managed Agents beta, the `rubric` of a `user.define_outcome` initial event on `POST /v1/deployments` tells the grader how to assess the outcome, and it has two forms. With `type: "text"`, you supply `content` inline, up to 262144 characters. That content can be plain text or markdown, and the grader treats it as freeform text. With `type: "file"`, you supply the `file_id` of a rubric uploaded through the Files API.

```json
{ "type": "text", "content": "- Covers all three regions\n- Includes totals" }
```

```json
{ "type": "file", "file_id": "YOUR_FILE_ID" }
```